A review tool written in C# wants Claude to start including type annotations on the second turn without rewriting its prompt of "You are a code reviewer." One `List<MessageParam>` grows across the turns: first the assistant reply, next the follow-up question, and finally the new rule. That final entry, in Anthropic's C# SDK for the Claude API, is a `SystemMessageParam`. Here `client` is an `AnthropicClient`, `messages` is the list sent the first time, and `first` is that call's response.

```csharp
messages.Add(new AssistantMessageParam { Content = first.Content.Select(b => new ContentBlockParam(b.Json)).ToList() });
messages.Add(new UserMessageParam { Content = "Now review the calling code." });
messages.Add(new SystemMessageParam { Content = "From now on, include type annotations." });

var second = await client.Messages.Create(new MessageCreateParams
{
    Model = "claude-opus-5-6",
    MaxTokens = 1024,
    System = "You are a code reviewer.",
    Messages = messages,
});
Console.WriteLine(second.ID);
```